During code review for a birdwatching quiz, a teammate asks why a one-letter answer needs room for 1024 tokens when the old request allowed just one.

The old Claude Opus 4.5 request used a prefill, a final `assistant` message reading `The answer is (`, so `max_tokens=1` was enough. `claude-opus-5-6` rejects a prefill and has thinking on by default. Thinking tokens count toward `max_tokens` in the Claude Messages API, so the Python request leaves headroom:

```python
message = anthropic.Anthropic().messages.create(
    model="claude-opus-5-6",
    max_tokens=1024,
    system="Answer with only the letter of the correct option. Work it out in your thinking first. The reply is plain text with no Markdown and holds nothing but the answer.",
    messages=[{"role": "user", "content": "Which bird is an owl? (A) Robin, (B) Tawny, (C) Wren"}],
)
```

The `system` prompt, not the token limit, keeps explanation out of the reply. Java and PHP name the limit `maxTokens`, and C# and Go name it `MaxTokens`.